All machines at an auto-parts lookup company come with a shell setting that sends Claude traffic through a shared caching proxy. An administrator there is about to create workspaces with Terraform and wonders where the high-privilege token will travel.

The setting is `ANTHROPIC_BASE_URL`. When it names a proxy or gateway, the Anthropic Terraform provider (`anthropics/anthropic`, in beta) can send the `org:admin` token to that address. This is the organization-level token that organization resources need on the Claude API. To avoid that, the administrator removes the variable for the duration of each Terraform command:

```bash
env -u ANTHROPIC_BASE_URL terraform plan
env -u ANTHROPIC_BASE_URL terraform apply
```

The prefix goes on every Terraform command, including a destroy, because it unsets the variable only for the command it starts.